The Get Plugin Marketplace endpoint (`GET /v1/organizations/plugin_marketplaces/{marketplace_id}`) in the Claude API's beta Plugins API accepts two kinds of credential. The first is an Admin API key holding the `read:plugins` scope or the `read:org_audit` scope. The second is a Compliance Access Key holding the `read:compliance_org_data` scope, and that scope is accepted only while the Compliance API is enabled. The endpoint serves Claude Enterprise organizations only, excluding those with HIPAA readiness enabled.